**Which events follow a Centralized Management rollout?**

*Our parent organization is setting up Centralized Management, and I want to follow progress in the Compliance API, including which organizations have approved.*

Four activity types in `GET /v1/compliance/activities` cover it. `parent_organization_centralized_management_setup_updated` tracks the parent's setup: it was started, abandoned or completed, its proposed administrators changed, or its remaining organizations were force approved.

For individual organizations, watch `parent_organization_centralized_management_organization_updated`. It means either that an organization's approval of the setup changed or that its administrators were reminded to approve, so an entry doesn't always indicate a new approval.

Enrollment of the parent is recorded as `parent_organization_centralized_management_enrolled`, and unenrollment as `parent_organization_centralized_management_unenrolled`.